**Light coverage for early-stage competitors**

Early-stage programs, classed as threat Level 3–4, need little beyond the basics: how their mechanism is differentiated and, where one stands out, a key differentiator. Those additions sit on top of what is gathered for every competitor, namely a detailed mechanism of action plus development stage and timeline. This split between universal and early-stage targets belongs to the Research phase of the asset-comps skill, kept in Anthropic's anthropics/life-sciences GitHub repository.